Helm, Argo CD and `kubectl apply` (or Kustomize) are the install methods for the Claude Enterprise MCP tunnel chart. Helm uses `helm install`, Argo CD uses an Application, and the third method applies the manifests rendered into `rendered.yaml` with `kubectl apply -f rendered.yaml`. Both `kubectl apply` and Kustomize require the **Your own server certificate** option. When you have installed with Helm, `kubectl apply` or Kustomize, check the rollout:

```bash
kubectl -n mcp-tunnel rollout status deployment/mcp-tunnel
```